**Where do I actually register my gateway for Claude Tag, and what goes in the address box?**

Open admin settings, find **Claude Tag** in the sidebar, and go to the **Federated agent access** page. In its **Gateways** section, click **Connect a gateway**. You must be an organization Owner, or an admin with full Claude Tag management permission.

A gateway is the service you run between Claude and your internal systems. In the **Gateway address** field, type its host only, in lowercase, beginning with `https://`, for example `https://gateway.example.com`. The console rejects a path, port, trailing slash or IP address. Whatever you enter becomes the audience of the identity tokens Claude sends, so your gateway should check for that same value.